Bridge-load simulations at an engineering firm take forty minutes each. The developer hoped that letting the agent work on other things in the meantime would also let the simulation call run that long, yet it keeps timing out.

Async tools in Claude Managed Agents (`async_tools={"type": "enabled"}` at session creation) let the agent continue while calls run, but calls keep their time limits. `bash` gets about 5 minutes. A custom tool served by `EnvironmentWorker` or the session tool runner gets 325 seconds. A custom tool that your own code answers without either helper has no limit, so the simulation belongs there. In Python, `call` is the `agent.custom_tool_use` event:

```python
text = run_simulation(call)  # your own code, which returns text
client.beta.sessions.events.send(session.id, events=[{
    "type": "user.custom_tool_result",
    "custom_tool_use_id": call.id,
    "content": [{"type": "text", "text": text}],
    "is_error": False,
}])
```